**Low-credit emails for an organization with no Owner**

When a Claude for Government organization has neither an Owner nor a Primary Owner, its low-credit emails reach the tenant's administrators. The Compliance API marks the delivery on the `spend_alert.delivered` activity:

```
recipient_scope: tenant_admins
```

Release 2026.11.12.1 introduced this routing. It also let tenant administrators create an organization and manage it themselves, by leaving the newly optional **Primary Owner email** empty in the tenant portal's **Add organization**.